Optional scopes are Zoom granular scopes (the fine-grained OAuth scopes for new apps) marked so that users choose whether to grant them. The zoom-oauth skill in the partner-built Zoom plugin (anthropics/knowledge-work-plugins) shows two forms of authorize request. Basic authorization uses the build flow defaults:

```
https://zoom.us/oauth/authorize?response_type=code&client_id={CLIENT_ID}&redirect_uri={REDIRECT_URI}
```

Advanced authorization sets custom scopes for each request, listing required ones in `scope` and optional ones in `optional_scope`:

```
https://zoom.us/oauth/authorize?client_id={CLIENT_ID}&response_type=code&redirect_uri={REDIRECT_URI}&scope={required_scopes}&optional_scope={optional_scopes}
```